Devon leads the AI rollout at an engineering firm and was told he now has access to adoption numbers. He has clicked through every part of organization settings and found no charts, so he assumes the grant failed.

He is looking in the wrong place. On Claude Enterprise plans, the Analytics page is reached through Analytics in the user menu, and organization settings doesn't lead to it. What it requires is a custom role with the Analytics admin permission set to View, for a member whose role is "Custom."

Analytics has no "Can manage" level, so there is no higher setting to request. Its View level isn't purely read-only either: where surveys are available, Devon can also create, close, and delete them.